A platform engineer runs Claude Code inside a script with nobody watching. She wants any action that would normally wait for a yes or no to be refused on the spot. Her machine also has a mod installed, and she assumes the refusal covers everything without exception.

The `dontAsk` permission mode fits her main goal: Claude Code auto-denies every tool call that would otherwise prompt the user.

```bash
claude --permission-mode dontAsk
```

Her assumption about the mod is wrong in two ways. First, a mod she installed can still approve some of the calls that `dontAsk` would deny. Second, `dontAsk` shouldn't be relied on to stop a tool call that a mod makes itself. She should therefore account for what her installed mods approve and call, and not treat the mode alone as the complete boundary.